On the shared operations calendar at a wind farm operator, there are reminders for turbine inspections and none for the credential that links the maintenance assistant to its internal servers. The engineer who just received a fresh one wonders whether its end date matters once everything is running.

It does. In a Claude Enterprise MCP tunnel, that credential is the connect token. The tunnel client, a component of the tunnel stack that the engineer runs, reads the token when it starts. Soon after the token expires, the client disconnects, even though it has been running the whole time.

So the engineer writes down the expiry date of every new token on the day it arrives, then switches each install that still uses the old token. Before the recorded date, an Owner creates the next token in claude.ai and the installs are switched again.